**Truncated assistant turns in advisor agent loops**

A truncated assistant turn is one that ended with `stop_reason` `max_tokens`. In an agent loop using Claude's beta advisor tool, it cannot simply be re-sent as the final entry in `messages`, because that counts as a prefill, which Claude 4.6 and later models reject. Two recoveries exist:

- Remove the turn from `messages` and retry with a higher `max_tokens`.
- Keep the turn and continue the response with a new user message, an option available only when the turn contains no `tool_use` block.